**How Claude Cowork handled conflicting revenue figures**

Claude Cowork, in Claude Academy's board-deck example, chose one figure when sources disagreed and noted the discrepancy in the data appendix. The Q3 finance report on Google Drive showed $4.2M in revenue and the Looker dashboard showed $4.6M. Claude used $4.6M because revenue from the Apex partnership closed after the report was finalized. Before sharing such a deck, the user should open the revenue reconciliation tab, confirm that the chosen figure matches the system treated as the source of truth, and spot-check the slide citing it.